Devon has written backend code for years but has never given Claude a tool of his own. Each time he starts, he stalls on login flows and hosting, and he still hasn't seen one call work from end to end.

Anthropic's quickstart "Build your first MCP server for Claude" is written for his position: developers new to MCP servers who want every piece working before they add authentication, hosting and real tools. An MCP server is a program that gives Claude tools to call. The one in the quickstart takes about 50 lines of JavaScript and needs no build step. It offers a single tool, `roll_dice`, and runs on Devon's own machine. He then connects it to Claude Code, Anthropic's command-line coding tool, and watches Claude call the tool.